**I assumed a Claude moderation prompt just asks for the word "safe" or "unsafe". Does Anthropic's example do something else?**

It asks for a JSON object with three fields. In the Python function `moderate_message(message, unsafe_categories)`, the prompt ends with these lines (braces are doubled because it is an f-string):

```text
Respond with ONLY a JSON object, using the format below:
{{
"violation": <Boolean field denoting whether the message should be moderated>,
"categories": [Comma-separated list of violated categories],
"explanation": [Optional. Only include if there is a violation.]
}}
Do not include markdown formatting or code fences in your response.
```

`violation` carries the yes-or-no decision, `categories` lists which of your unsafe categories were broken, and `explanation` is requested only for violations. The closing line forbids markdown and code fences, and the example passes the reply text straight to `json.loads`.